There are two ways to trigger an S&P Global skill in Claude Cowork after installation. A plain-language request activates the relevant skill automatically, or the user types / in the chat to list the commands and pick one explicitly. To fit a firm's terminology, templates or workflows, the Customize button is available when viewing the installed S&P Global Plugin, whose README calls the defaults "a starting point, not a prescription."